Overnight, a furniture catalog team submits thousands of product-description jobs in bulk. The next morning a colleague tries to collect the results with her own key, which belongs to a different project area, and she can't reach them.

The cause is workspace scoping on Claude Platform. A workspace is a division within an organization, and a request can access only resources in the workspace where it runs. Workspace-scoped resources include:

- Message Batches created through the Batch API
- Files created through the Files API
- Skills created through the Skills API

Her request has to run in the workspace where the batch was created, for example with a key scoped to it. The same applies to any style-guide files or Skills that the team created there. Prompt caches are also isolated by workspace on the Claude API and on some cloud platforms, so two workspaces there don't share cached prompts.